**After I bumped one agent in my coordinator's list, two other agents jumped to their newest versions. I never touched them. What went wrong?**

Most likely you sent those two entries without a version. In Claude Managed Agents on Amazon Bedrock (beta), an entry in a coordinator's agent list that has no `version` (C#, Go: `Version`) moves to the latest version of that agent.

Two rules apply when you update a coordinator to name one agent's new version. First, the update replaces the agent list, so the request must contain the whole list and not only the agent you changed. Second, every other entry should carry the `version` it had before. To undo the jump, update the coordinator again with all agents listed and the earlier versions filled in for those two.